**The task was finished before anyone clicked approve**

Occasionally a reviewer opens a pending call in Claude Managed Agents and finds that its goal has already been reached. With async tools on, the agent keeps working during the wait and can use a different route. Meanwhile other calls may have rewritten files, changed directory or set shell variables, and a later call that was allowed may have started ahead of this one. The `user.tool_confirmation` you send approves the call's input only, not that surrounding state.